The name `MessageCreateParams` does not point to a single class in the Anthropic C# SDK for the Claude API. `Anthropic.Models.Messages` defines one, and `Anthropic.Models.Beta.Messages` defines another. The class has to match the client path: `client.Messages.*` takes the non-beta version, and `client.Beta.Messages.*` takes the beta version. Fully qualified names show the difference.

```csharp
// for client.Messages.*
Anthropic.Models.Messages.MessageCreateParams
// for client.Beta.Messages.*
Anthropic.Models.Beta.Messages.MessageCreateParams
```